On Monday a data analyst starts work at a publishing house, and the IT administrator handling her onboarding wants to place her in the analytics team's access group from a script.

For this the Claude API has a beta endpoint named Add RBAC Group Member, which adds a User to an RBAC Group. The administrator sends a POST request to the group's members path, with the group's ID in place of `{rbac_group_id}`:

```
POST /v1/organizations/rbac_groups/{rbac_group_id}/members
```

One condition decides whether the script can do the job. If the analytics group was provisioned by an identity provider, meaning its source type is `"scim"`, its membership cannot be modified via the API, and this endpoint cannot be used to add the analyst to it. The administrator therefore needs to know the group's source type before relying on the POST call.